Developers who want their Claude-powered applications and agents to deliver up-to-date insights need a way to bring current information from across the web into Claude's answers. Anthropic addressed that need on May 7, 2025, in an announcement titled "Introducing web search on the Anthropic API." The new tool it described, web search, lets Claude reach that current information through the API.